**An unexpected sign-in prompt with a headers-only bootstrap server**

A sign-in prompt at launch is a dead end for Claude Desktop users whose bootstrap server authenticates by request headers alone, because that sign-in works only when the server implements the device-code grant. The same rejection during a background check is quieter: nobody is prompted, the current configuration stays in force, and the app tries again at the following check. In both cases the cached helper output is thrown away so `bootstrapHeadersHelper` runs afresh on the next fetch. The trigger is a `401` or `403` response, which such a server should send only when a credential is truly unusable.